**Three models in my `fallbacks` list, but the response was a refusal after only the first backup ran. Also, one of my tools calls Claude itself, and that call never fell back. Two bugs?**

Probably neither. Some refusal categories are excluded from server-side fallback, the beta enabled with `server-side-fallback-2026-07-01`. When the requested model or any listed model refuses with one of them, the chain ends right there: the API hands you that refusal and leaves the remaining entries untried.

The tool behavior is by design too. The scope of `fallbacks` is the one request that carries it. A model call made from inside one of your tools doesn't pick up the field from the request that led to the tool call.